Before a sprint, the lead of a wildfire-tracking dashboard asks two things about letting the Claude API prune old search output from its agent's history: how mature the capability is, and what switches it on.

The capability is context editing, and it is in beta. It supports two kinds of clearing: tool result clearing and thinking block clearing. A request enables it by carrying the beta header `context-management-2025-06-27`.

In the Python SDK, the call goes through `client.beta.messages.create`, the header value goes in `betas`, and the chosen strategy goes in `context_management`:

```python
response = client.beta.messages.create(
    model="claude-opus-5-6",
    max_tokens=4096,
    messages=[{"role": "user", "content": "Search for current wildfire reports"}],
    tools=[{"type": "web_search_20250305", "name": "web_search"}],
    betas=["context-management-2025-06-27"],
    context_management={"edits": [{"type": "clear_tool_uses_20250919"}]},
)
```

Naming only the strategy type, as here, leaves all other configuration options at their default values.